**Ask which stream you are reading before interpreting a message**

Before deciding who spoke to whom in a Claude Managed Agents (beta) multiagent session, identify the stream that carried the event. Every agent has its own thread, and message direction is relative to the thread being streamed, with no fixed tie to the coordinator. On the primary (session-level) stream the coordinator is the local party, so its tasks and follow-ups go out as `agent.thread_message_sent`, and agents' reports and questions come in as `agent.thread_message_received`. On a child thread's stream the subagent is the local party, and the same two names describe what that subagent sent and what reached it.